# How to mint a supersession key on an MCP App server (TypeScript)

Instance supersession lets older copies of an MCP App widget in a Claude conversation disable themselves when a newer copy appears. The copies are ranked by an election key that your server creates.

**Before you start.** You need a registered UI resource, a registered tool, and an `App` instance created from `@modelcontextprotocol/ext-apps`. The SDK Quickstart covers these if you don't have them.

**1. Define the key.** It is a `{createdAt, seq}` pair: `createdAt` holds server wall-clock time, and `seq` is a monotonic counter.

**2. Return it with the normal output.** Register the tool with `registerAppTool` and put the pair in `structuredContent`, the slot of an MCP tool result that carries a typed JSON payload. Here `server` is your existing MCP server object:

```ts
import { registerAppTool } from "@modelcontextprotocol/ext-apps/server";
import { z } from "zod";

let callSeq = 0;

registerAppTool(
  server,
  "show_cart",
  {
    title: "Show cart",
    description: "Render the user's shopping cart as an interactive widget.",
    inputSchema: { items: z.array(z.string()).optional() },
    _meta: { ui: { resourceUri: "ui://cart-demo/cart.html" } },
  },
  async ({ items }) => {
    const list = items ?? [];
    const seq = ++callSeq;
    const createdAt = Date.now();
    return {
      content: [{ type: "text", text: `Cart rendered with ${list.length} item(s).` }],
      structuredContent: { items: list, seq, createdAt },
    };
  },
);
```

When Claude calls `show_cart`, the tool result is stored in the conversation transcript, and the key is stored with it.

**3. Make the key durable for production.** The `++callSeq` counter is per-process, which is enough for a demo. A production server should derive the key from something durable instead, for example a database row ID or a version number on the underlying record.